Token storage for Zoom Apps has one firm rule in the Zoom plugin's security guide (anthropics/knowledge-work-plugins): OAuth tokens should never be stored in the frontend. The guide names three frontend locations to avoid: localStorage, sessionStorage and cookies. Tokens belong on the server instead, and the guide's checklist for Zoom Marketplace security review includes the item "Tokens stored server-side (never in frontend)".